Claude Fable 5.2 is priced at $8 input and $40 output per million tokens, defaults to `high` effort on the Claude API, and has a June 2026 reliable knowledge cutoff. Claude Sonnet 5.6 is priced at $2 and $10, defaults to `medium`, and has an October 2026 cutoff. Each offers a 1M-token context window, 128K max output on the synchronous Messages API, and always-on adaptive thinking, in which the model decides how much to think.